**Do I need to save anything after creating a batch in Ruby?**

*My plan is a single Ruby process that submits a Claude API Message Batch, holds the returned object in memory, and prints the answers a minute later. Batches come back fast, right?*

Don't count on a minute. A Message Batch can take up to 24 hours to process. An ID that lives only in memory is gone if your process exits during that time, so store `batch.id` as soon as `create` returns:

```ruby
batch = client.messages.batches.create(requests: requests)
File.write("batch_id.txt", batch.id)
```

The later calls all take that ID. `client.messages.batches.retrieve` uses it to check the status, `results_streaming` uses it to read results, and `cancel` uses it to stop the batch. With the ID saved, a different run of your Ruby program can pick up the work.